The manufacturer's manual is the fifth of the five evidence sources used by the breakdown-diagnosis skill in Anthropic's Claude for Manufacturing plugin. The skill's evidence-sources reference lists those sources in order of value: free-text close-out notes, the sensor window, maintenance history, photos, and then the manual. It describes the manual as a PDF sitting in a document library, containing troubleshooting trees keyed to fault codes, tolerances and specified procedures. According to the reference, the manual holds exactly what is needed and is never opened during a breakdown.